**Why a retry on Claude Opus 4.8 shows no thinking**

When a refused request has no `thinking` field and is retried as is on Claude Opus 4.8, that model answers without thinking. Patching only the retry causes a second problem: a credit token, sent to redeem fallback credit, then fails its match against the original request. The fix starts earlier. Include this setting from the very first request, so that the original and the retry both carry it:

```json
"thinking": {"type": "adaptive"}
```